With `artifactsDesignSystemsEnabled` ("Allow design systems") off in Claude Desktop on 3P (third-party mode), users cannot add or pick a design system, and neither the organization's default nor their own applies. Nothing is deleted, and a conversation keeps the design system that it already uses. Unset differs from off: while the key is unset, a plugin listed in `artifactsDesignSystemPlugins`, the list of design system plugins, stays available.